Each month, the office manager of a sailing-equipment shop screenshots the staff page in claude.ai so the owner can see who has access. A part-time developer offers a few lines of Python instead.

The shop has a Claude Enterprise organization, so the Admin API's member list fits. It requires an Enterprise Admin API key with the `read:members` scope. The developer sets the `ANTHROPIC_API_KEY` environment variable to that key, and the Python SDK reads it from there:

```python
import anthropic

client = anthropic.Anthropic()

for user in client.organization.users.list(limit=20):
    print(f"{user.id}: {user.email} ({user.role})")
```

Members come back newest first, each with an ID, an email address and an organization role. The `limit=20` argument sets the page size; the loop keeps fetching pages, so everyone is printed.